Every night, a billing analyst at a consulting firm copies her consultants' recorded hours from Jira Cloud into an invoicing database. Reloading everything is slow, and she wants only the entries that changed since the last run.

The Jira API reference in the jira-api skill of Anthropic's claude-tag-plugins repository lists an endpoint meant for this kind of incremental sync: `GET /rest/api/3/worklog/updated`. It returns the IDs of worklogs (Jira's time entries) that changed since a timestamp.

For work on one entry, such as correcting a mistyped duration or removing a duplicate, a single path handles reading, editing and deleting:

```
GET    /rest/api/3/issue/{keyOrId}/worklog/{id}
PUT    /rest/api/3/issue/{keyOrId}/worklog/{id}
DELETE /rest/api/3/issue/{keyOrId}/worklog/{id}
```

Here `{keyOrId}` is the issue's key or numeric ID, and `{id}` identifies the worklog.